**Q: Could someone give me a curl command I can paste to delete a memory? I'm using an Anthropic API key.**

This command calls the Claude API's Delete a Memory endpoint (beta) on `api.anthropic.com`:

```bash
curl https://api.anthropic.com/v1/memory_stores/$MEMORY_STORE_ID/memories/$MEMORY_ID \
    -X DELETE \
    -H 'anthropic-version: 2026-10-21' \
    -H 'anthropic-beta: agent-memory-2026-07-22' \
    -H "Authorization: Bearer $ANTHROPIC_API_KEY"
```

Set `MEMORY_STORE_ID` to your store's `memstore_...` ID, `MEMORY_ID` to the memory's `mem_...` ID, and `ANTHROPIC_API_KEY` to your key, which travels as a bearer token. Because the command has no `expected_content_sha256` query parameter, the deletion is unconditional. Success returns HTTP 200 with `type: "memory_deleted"`.